**`ant apply --yes agents environments` in the Linear quickstart**

`ant apply --yes agents environments` provisions the agent for the Linear × Claude Managed Agents bridge. It is run from the quickstart directory and needs ant 2.0 or later. The command creates the agent from `agents/linear-assistant.md` and the environment from `environments/linear-assistant.yaml`, then records their IDs in `claude-lock.json`, which `src/resources.ts` reads. Re-running it pushes file edits onto the same resources. The server itself runs with `bun run dev`.

```bash
ant apply --yes agents environments
bun run dev
```